Michael Moore, Anthropic's Cybersecurity Lead, writes that logs say what happened but not whether it matters. In "Seven security projects for defenders to start now" he recommends giving security agents read access to the context analysts carry in their heads: source code, asset inventory, service ownership, network topology, change records and past incident reports. He warns that this combined access would be valuable to an attacker, so each agent should get its own identity, be limited to the sources it needs, and have what it reads in logs treated as untrusted input.